**How do I limit Claude API access from GitHub Actions to one repo?**

Name the repository in the federation rule's subject prefix. With Workload Identity Federation, that rule is compared with the `sub` claim of GitHub's identity token, and the claim opens with `repo:<owner>/<repo>`. Inside the rule's `match` block, set:

```json
"subject_prefix": "repo:your-org/your-repo:*"
```

Runs from the organization's other repositories no longer match. The trailing `*` leaves the event part of `sub` open, which may be `ref:...`, `environment:...` or `pull_request`. Choose this looser form only when the rule has to serve several event types from that repository, and combine it with a `ref` constraint under `claims`.